**Q: Can Claude Tag use a tool like our issue tracker on its own initiative, without borrowing some person's login?**

Yes, if you give Claude access of its own. After launch, you connect the tool on the Claude Tag admin page at `claude.ai/admin-settings/claude-tag` using credentials that belong to Claude rather than to a person. Claude then works in that tool, and it can use the tool for work it starts on its own.

This is one of two ways Claude Tag, Claude working in your team's Slack channels, reaches other tools. The other is personal connectors, where Claude uses a member's own claude.ai connectors for that member's requests in a channel.